**Look into: the one case flagged immediately**

Look into verdicts in the daily Compliance API Security posture comparison usually require the next run that reads the organization to show the mismatch again. One is flagged for review at once. The newest stored activity is `attested`, `changed`, or `renewed` with `completed`, and its `created_at` is later than your first run for the organization. On the first run comparing it, the response has `attestation` `null` and `status` `failed` with a `current_value`. There is no wait because the Security posture page may show a failing check as Passed.